**MCP statuses that report a configuration decision**

`Pending approval`, `Rejected`, `Disabled for this project`, and `Blocked by enterprise managed policy` are four statuses that Claude Code shows for MCP (Model Context Protocol) servers. Each reports a configuration decision, so `claude mcp get <name>` prints it without connecting to the server. The list command shows three of the four: `claude mcp list` prints all of them except `Rejected`.

```bash
claude mcp get <name>   # can print all four
claude mcp list         # prints all but Rejected
```